**I'm tired of re-explaining the same background to Claude every time I work on our product launch. Is there somewhere to keep it all, ideally where my team can work too?**

Use a Project. Projects in Claude create dedicated workspaces, and they offer three things that match your situation. Persistent knowledge keeps your background material in the workspace. Custom instructions let you state how Claude should work there. Team collaboration lets colleagues work with you in that space.

For a product launch, you could create one Project, add the launch background as its knowledge, and write custom instructions describing the tone and format you want Claude to use.